# How Claude Code names the agents inside a plugin

A Claude Code plugin is a directory of components such as skills, hooks, and subagents. A subagent is a separate assistant, with its own instructions and context window, that Claude can delegate a task to. Each Markdown file under the plugin's `agents/` directory defines one, and each receives a scoped name that begins with the plugin's name.

The files don't have to sit directly in `agents/`. Claude Code walks the subfolders recursively and builds the scoped name from the plugin name, every subfolder on the path, and the file name, with colons between them. Three things affect the result, as this table shows for a plugin named `my-plugin`:

| Setup | Scoped name |
|---|---|
| `agents/review/security.md` with no `name` field | `my-plugin:review:security` |
| The same file with `name: audit` in its frontmatter | `my-plugin:review:audit` |
| `"agents": "./custom/review/security.md"` in the manifest | `my-plugin:security` |

The second row shows how far the frontmatter `name` reaches. It stands in for the file name and nothing else, so the plugin prefix and the `review` segment both remain.

The third row involves the manifest, which is `.claude-plugin/plugin.json`. A file listed in its `agents` field gets no folder segments at all, even though the path passes through `custom/` and `review/`. That field also replaces the scan of `agents/`.

One limit applies to the `name` field. When the value runs past 256 characters, Claude Code disregards it and falls back to the file name, exactly as it does for an agent with no `name`.